Message threads pay off on the Claude API when three conditions meet. First, many calls share one history that grows by appending and is never rewritten. Second, the gap between calls is shorter than a thread lasts, counting both tool execution time and the user's pauses. Third, there is something heavy to skip, such as a long accumulated prompt, large payloads or a slow uplink. A thread lets calls after the first send only new messages, so these conditions decide how much it can save.